To manage Claude Platform's Workload Identity Federation resources from code or a terminal, pick the name that matches the resource and the tool. For service accounts, Python uses `client.organization.service_accounts`, TypeScript `client.organization.serviceAccounts`, Go and C# `client.Organization.ServiceAccounts`, and the `ant` CLI `ant organization:service-accounts`. For issuers, Python has `client.organization.federation.issuers`, Go and C# have `client.Organization.Federation.Issuers`, and the CLI has `ant organization:federation:issuers`. Rules are reached through `client.organization.federation.rules` in Python, `client.Organization.Federation.Rules` in Go and C#, and `ant organization:federation:rules` on the command line.

```python
client = anthropic.Anthropic()

issuers = client.organization.federation.issuers.list(limit=20)
```